**Mid-run plan revision in Claude Code**

Claude Code's task lists can change while a task is running, because Claude does not treat its plan as fixed. Lydia Hallie, a member of technical staff on the Claude Code team, illustrates this in "Choosing a Claude model and effort level in Claude Code" (July 7, 2026) with a debugging plan built around three hypotheses. If step 1 finds the bug, investigating hypotheses 2 and 3 may no longer be necessary. Claude typically states this outright, along the lines of "the first check found it, so the remaining checks aren't needed," and skips ahead.